The ad-manager skill's diagnostics reference, in Anthropic's Small Business plugin, lists what common ad metrics answer and where they mislead. Spend tells what a campaign cost but nothing on its own. Impressions count how many times an ad showed, and they reward cheap, worthless audiences. Cost per click measures the cost of attention but says nothing about quality. CTR, the click-through rate, shows whether the creative earns attention, yet a great CTR to a bad landing page still produces nothing.